An engineering team that wants a commerce agent running on Claude within days has a blueprint from Anthropic to start from. It supplies harnesses, patterns and guardrails, along with reference implementations of both a shopping agent and a merchant agent that cover retail, travel, telecom and ticketing platforms. Anthropic's September 2, 2026 guide to commerce agents points readers to this blueprint, which is the repository anthropics/commerce-agents.